A user who already has a backend and needs nothing more than direct calls to Zoom's API is a case for the `rest-api` skill, which Claude is instructed to chain with. A user who wants one Node.js server handling Zoom auth, webhooks and API calls together, with minimal glue code, is a case for Zoom Rivet. Both rules come from the routing guardrail of the `rivet-sdk` skill in the partner-built Zoom plugin for Claude.